Deleting the `data-verify-total` attribute from `TodoApp.tsx` produces a precise diagnosis in three places: the dashboard, `bun run verify` and `window.__verify`. The checks that fail are `dom-contract` and `counts-add-up`. This breakage ends a suggested trial in which an AI agent or Playwright first opens `/verify`, lists what can be checked, chooses a unit, visits that unit's route and confirms the verdict:

```js
window.__verify.manifest()
window.__verify.current().verdict === 'PASS'
```

The trial comes from the README of Verifiable React, a workshop sample in Anthropic's anthropics/cwc-workshops repository.